**Research preview MCP tunnels in claude.ai**

A research preview tunnel is an MCP tunnel in claude.ai that has its own upgrade procedure, titled "Upgrading from research preview". Its page in claude.ai identifies it in one of three ways: it shows a **Beta** badge, it shows **Beta token**, or it has no **Connect tokens** section. An organization that already has such a tunnel should read the upgrade procedure first, before it follows the Claude Enterprise setup that deploys the tunnel stack to Kubernetes.